A network device record may need a unique identifier, a machine name, two kinds of IP address, an admin link and an owner's address. In a schema for Claude structured outputs, the matching string formats are `uuid`, `hostname`, `ipv4`, `ipv6`, `uri` and `email`. If the record also tracks an install day, a nightly backup hour, a last-seen timestamp and an uptime span, use `date`, `time`, `date-time` and `duration`. Those ten are the string formats the Claude API supports for structured outputs.